Halfway through a long conversation with Claude Code, a data engineer named Luis wrote a new tool server into his project's configuration file and saved it. He asked Claude to use the new tool, and it wasn't there.

The timing explains it. Claude Code reads `.mcp.json`, the project-root file that lists MCP (Model Context Protocol) servers, when it starts up. A session that was already running began before Luis saved his change.

He needs to start a new Claude Code session in that project. If Claude Code asks him to approve the servers from the file, he approves them. Then he types `/mcp` in the session, which opens the panel of servers and their statuses, and confirms that each one shows as connected. A server that shows an error there needs troubleshooting before Claude can use it.